### Is pausing mandatory for compaction?

*Hi all, first time with threshold compaction on the Claude API. Some samples have `pause_after_compaction`, some don't. How do I know which style I need?*

Ask whether the latest exchange has to survive word for word. Threshold compaction (beta, `compact-2026-01-12` header) summarizes older context once input tokens reach your trigger. If exact recent wording matters, say a draft contract clause that the user is still editing, add `"pause_after_compaction": True` to the `compact_20260112` edit. Then reinsert those turns after the returned `compaction` block. If continuing from the summary alone is good enough, leave the option out. You don't rebuild the message list in that case. You just append `response.content` as the assistant message, and any `compaction` block comes along with it.